Brex's AI lead, David Horn, gave Anthropic's case study a concrete example of the future that the spend management company is building toward. He described an AI "having a deep understanding of the company's policies and SOPs so that all review and audit actions for clear-cut spend cases can be fully automated, escalating only the grey areas to humans for judgment calls." The example illustrates his larger goal, in which customers converse with an AI that handles financial operations automatically.